Estimating the cost of a tool-assisted answer from the opening request alone misses part of the bill. With the Claude Messages API, the follow-up request is charged for the tool and the question as well as the tool call and its result. In Anthropic's weather example, input climbs from 610 tokens to 720, while output is 74 tokens and then 41. Each response gives these counts as `input_tokens` and `output_tokens` inside its `usage` object.